Agents at a furniture-moving company are asked for permission when Claude wants to load the crew-scheduling routine served from the dispatch system. They'd like to say yes once. The developer who supports them wants to know how, and where the answer is kept.

In Claude Enterprise, when skills from connectors are on, a user can select **Always allow** to let Claude load a connector's skill. Anthropic saves that choice for that user, so each agent makes the selection individually.

The saved record contains the choice along with the connector's ID and the skill's name and version. The company uses customer-managed encryption keys (CMEK), meaning its own key encrypts its Claude data, but this approval is an exception: it's encrypted with Anthropic's key. The developer notes both points in the dispatch team's help page.